The Account category in the Zoom plugin's classic OAuth scopes reference (`skills/oauth/references/classic-scopes.md` in Anthropic's knowledge-work-plugins repository) holds three scopes. `account:master` is described as "View and manage sub accounts", `account:read:admin` as "View account info", and `account:write:admin` as "View and manage account info". Each of these Zoom permissions is followed by its own list of associated APIs.